**Q: What should my Claude Tag API client do if an error comes back with an `error_code` I've never seen?**

Fall back to the HTTP status and handle the response by that. New values can appear in `error.details.error_code` at any time, so an unknown code shouldn't crash your client.

The same openness applies to several `type` fields in this beta API for Claude Enterprise organizations. These are the `type` of:

* a guest policy
* a reply mode
* a setting's source
* a Bundle target
* a credential's authentication
* a domain entry's action

For each of them, and for `error_code`, keep an unfamiliar value as an ordinary string and carry on. If you branch on known values, add a default branch that doesn't fail.